**Will the list include sessions from before capture began?**

*Chasing a few oddities in our Compliance API export. Some old Cowork sessions are absent, one has a `created_at` later than the user says it started, and another has unavailable messages.*

All three can be normal for local sessions, which run on users' machines in Claude Enterprise organizations. `GET /v1/compliance/apps/sessions/local` lists a session only if at least one of its Claude API calls was captured.

A session that finished before capture started for your organization has no captured call, so it isn't listed. One that was in progress when capture started is listed, with `created_at` set to its first captured call, which is later than its real beginning. Being listed also doesn't guarantee a full transcript: individual messages can be marked as unavailable, for example when Anthropic's data-handling policies withhold their content.